Ample Computer supports scheduled jobs and servers, according to its Claude marketplace listing. A scheduled job is a task that runs on a timer, such as a report every night or a cleanup every hour, and Claude can set one to run. Claude can also create a server through the plugin, run commands on it and keep bots and background workers running.